**Q: Our company uses Justworks. Is there a way to get at that data from inside Claude?**

Yes. The Claude marketplace lists the Justworks Official MCP Server, which connects a Justworks account to Claude. Once the account is connected, the company's HR data can be reached within Claude. The listing's tagline names four kinds of information: "Access your company, employee, payroll, and time data". The server exposes this data through 24 named tools, which are individual operations such as `list_members`, `list_payrolls` and `get_company`. Its marketplace page carries an "Add to Claude" link.